**Which Zoom skills to use, and in what order**

A freelance developer, Tomás, has been hired by a yoga studio to schedule online classes automatically and track what happens to them. He has the Zoom plugin for Claude installed and wants to know which of its skills cover a job that mixes logins, scheduling and live updates.

The plugin's guide "Meeting + Webhooks + OAuth Refresh Orchestration" prescribes a chain of four skills, each with its own duty:

1. `zoom-general` classifies the request.
2. `zoom-oauth` handles token brokerage and refresh control, meaning how access tokens are handed out and renewed.
3. `zoom-rest-api` creates the meeting.
4. `zoom-webhooks` receives real-time updates.

Classification comes first. The other three skills line up with the three tasks that the guide solves together: safe OAuth refresh, meeting creation and webhook processing. For the studio project, Tomás works through the four in that order.